**Our refresh jobs sit on a queue that sometimes delivers the same message twice, minutes apart. Harmless?**

It can cost you the customer's connection. In Linked billing, part of Claude Platform OAuth (a Beta Service whose behavior can change), each refresh replaces the refresh token that your app sent to `auth.claude.com`. A redelivered job that carries the old token is therefore sending a replaced one. If it arrives after 30 seconds, it gets `invalid_grant` and ends the connection, which is the record tying the customer's Claude organization to one of your user profiles. Every token is revoked, the customer shows as **Unlinked**, and nothing can bill them until they link again. Make sure that a duplicate job can never send a token that an earlier refresh might have used.